Ravi works in a repository with a dozen subprojects, several of which have a folder called `build`. When Claude moves into one subproject and deletes something in the same line, he worries that a preview might describe the wrong folder.

The Blast Radius mod for Claude Code, which holds risky shell commands and shows what they would change, follows folder changes on the command line. If the line moves first with `cd dir &&`, with `pushd`/`popd`, or with `git -C dir`, the mod measures in that folder. For a line such as this one, the report covers `build` inside `dir`:

```bash
cd dir && rm -rf build
```

Parentheses are treated as the shell treats them: a `cd` inside `( ... )` applies only inside the parentheses, so it doesn't change where a later part of the line is measured.